**I assumed `Client::builder()` and `ClientBuilder::from_env()` were interchangeable for the cloud clients in Anthropic's Rust SDK, since both let me chain options. Any real difference?**

They differ on credentials. For the cloud platform clients in `anthropic::platforms`, the Claude API Rust SDK finds the default AWS or Google credentials when you start from the platform's `Client::from_env()` or `ClientBuilder::from_env()`. `Client::builder()` doesn't look for any credentials.

To get credential discovery and still chain a setting such as the region, begin with `ClientBuilder::from_env()`. Here is the Amazon Bedrock case, with the `bedrock` Cargo feature enabled:

```rust
let client = anthropic::platforms::bedrock_mantle::ClientBuilder::from_env()
    .region("us-east-1")
    .build()?;
```

Take these constructors from the platform's own module. Models on `bedrock-runtime` only, such as Claude Opus 5.6, use the `bedrock` module instead of `bedrock_mantle`.